Some tools return information that an agent needs for the whole conversation, even while the Claude API clears older results from other tools. Tool result clearing (`clear_tool_uses_20250919`), part of the context editing beta (header `context-management-2025-06-27`), can exempt such tools by name. Their calls and results then stay in the prompt and continue to take up context. No tool is exempted by name until the developer supplies a list through `exclude_tools`, as in this Python argument:

```python
context_management={
    "edits": [{"type": "clear_tool_uses_20250919", "exclude_tools": ["web_search"]}]
}
```